To understand a PostHog data model from within Claude, a user can browse event definitions and property definitions. For context there is lookup of PostHog docs, and for finding things there is search that spans all PostHog entities. The Claude marketplace listing attributes these three abilities to the PostHog connector.